# Interview practice: filtering a session's history from four toolchains

**Prompt.** A team operates a coding agent on Claude Managed Agents (beta). Its backend is in Python, one service is in C#, and on-call engineers use curl and the CLI. The team wants each toolchain to fetch only the agent's tool calls and tool results from a session. How would you do it?

**A strong answer starts with the unfiltered call.** Listing a session's past events returns its full history. In Python that is `client.beta.sessions.events.list(session.id)`, where `client` is the SDK client, and the events are in the response's `data` attribute.

**It then adds the filter.** The listing takes event type strings and returns only events of those types:

```python
events = client.beta.sessions.events.list(
    session.id,
    types=["agent.tool_use", "agent.tool_result"],
)
for event in events.data:
    print(f"[{event.type}] {event.processed_at}")
```

This prints `agent.tool_use` and `agent.tool_result` events and nothing else.

**It names the parameter correctly in each place.**

| Interface | Filter name |
|---|---|
| Python SDK | `types` |
| C# (also Go) | `Types` |
| curl | `types[]` |
| CLI | `--type` |

**Follow-up.** After reading the tool activity, the team wants to restrict the agent for the rest of the session. What do they send? A `system.message` event fits, because revised constraints are one of its intended uses and its context covers the accompanying turn and all subsequent ones. A careful candidate adds the condition: the agent's primary model has to support the event, or the API rejects it with `model_does_not_support_mid_conversation_system`.